Three different `POST` routes act on Claude Managed Agents environments on Claude Platform on AWS, and each needs a different IAM action. Posting to `/v1/environments` requires `CreateEnvironment`, posting to `/v1/environments/{id}` requires `UpdateEnvironment`, and posting to `/v1/environments/{id}/archive` requires `ArchiveEnvironment`. Reads split the same way by path: `GET /v1/environments` is authorized by `ListEnvironments`, while `GET /v1/environments/{id}` is authorized by `GetEnvironment`. Removal through `DELETE /v1/environments/{id}` takes `DeleteEnvironment`. Whichever of these calls is made, its CloudTrail event type is Data rather than Management.